The monthly Claude bill for a museum's visitor guide app has started to worry its one developer. Each visitor question goes out with the same long block of exhibit descriptions, and she never knows what a request will cost until it has already run.

Her backend uses the Claude API TypeScript SDK (`@anthropic-ai/sdk`), which supports a cost strategy for each of those problems. Prompt caching handles repeated context: with a top-level `cache_control: { type: "ephemeral" }` on `client.messages.create`, the first request is billed at full cost and later ones pay less for the cached portion. How much less depends on the model. Token counting handles the guesswork: `client.messages.countTokens` returns `input_tokens` before she sends anything, and multiplying that number by the model's per-token input price gives an estimated input cost. Caching lowers the spend, while counting shows the input cost ahead of time.